The console's URL on a self-hosted Claude Managed Agents server matches the address that applications call. When they call `https://cma.example.com`, a browser opens the console at `https://cma.example.com/`. Clicking **Continue with SSO** there signs the person in through the identity provider. The server API key is not accepted as a way to sign in to the console.